**Ways a synthesized search answer goes wrong**

A keyword match alone is not a reason to include a result that is irrelevant. An answer should not sit beneath an explanation of method, nor should it leave out attribution for where its information came from. Condensing can also go too far, to the point that useful detail disappears. All four mistakes appear among the anti-patterns that Claude is told to avoid in the knowledge-synthesis skill of the enterprise-search plugin, in Anthropic's knowledge-work-plugins repository.